monday.com's "AI month" was an internal effort in May 2025 that dedicated four weeks to shipping AI features or products across the company. It was the culmination of the first of three phases in monday's rebuild of its work management platform. During that first phase, monday teams worked on embedding AI capabilities into the original platform, as an August 2026 claude.com article recounts.